**Which scan does a scan run event point to?**

A Claude Code Security scan run has a canonical scan, the one at `run_index=0`, but a request to archive or unarchive the run can name any scan within it. The Compliance API logs whichever scan was named, and when a run is resumed it logs the scan that had been paused. That tagged ID is the `scan_id` field of the `claude_code_security_scan_run_updated` activity from `GET /v1/compliance/activities`, so it should not be assumed to identify the canonical scan.